Ravi, a sales lead, wants a trophy to rush toward the viewer whenever his team closes a deal in Slack. The zoom concept in Anthropic's slack-gif-creator skill, which gives Claude knowledge and utilities for Slack GIFs, answers this by changing an object's scale and position over the frames.

To zoom in, the skill scales from 0.1 to 2.0 and crops the center. Ravi's trophy would start as a speck at a tenth of its size and finish at double size, with the middle kept in view. To zoom out, the scale runs from 2.0 to 1.0, so the object begins enlarged and settles at normal size.

There is an optional extra for drama: motion blur, added with a filter from PIL, the Python imaging library that the skill uses for drawing.